**Worked example: judging whether a new model improved**

A cell biologist has taken the Claude Academy course AI Fluency for Scientists (beta). Among the things she built there, besides a workspace where Claude knows her research and a weekly paper-finding agent, is a five-task benchmark that shows whether a new model is better at her work. She relies on it because, as the course notes, public scores for new models say little about one person's tasks. The results below are illustrative.

She first ran the benchmark twice in Claude with nothing changed:

| Item | Run 1 | Run 2 |
|---|---|---|
| 1 | pass | pass |
| 2 | pass | pass |
| 3 | fail | fail |
| 4 | fail | pass |
| 5 | pass | pass |

Item 4 flipped between identical runs, so she treats that change as noise. She keeps both tables as her baseline.

Later a new model comes out. The repeatable benchmark lets her test it in minutes, and it passes four items. Set against Run 1 alone, four passes instead of three looks like progress. Her two baseline runs, however, already differed by one item. The course's rule is to run the same test twice before believing a change in any AI result, and a gain no bigger than the gap between those two runs does not count. An improvement of one item is therefore not a gain here.

Following the course, she had decided in advance what she would do once a model proved better at her tasks. This result does not trigger that plan.